Wrapping the opening request in a catch-everything block seemed safe to the developer of a catering quote assistant: on any failure, resend in the plain way. That also swallows errors that have nothing to do with server-held conversations. With message threads (beta `message-threads-2026-08-12`, Claude Messages API), the hand-written Python pattern absorbs exactly one code on a create request, whether it is the first turn or a replay of the full transcript into a new thread:

```python
except anthropic.APIStatusError as e:
    if error_code(e) != "thread_unsupported_request":
        raise
    threaded = False
```

Here `error_code(e)` returns `error.details.error_code` from the error body. On `thread_unsupported_request`, the code marks the conversation as unthreaded and immediately resends that turn to `claude-opus-5-6` with the whole history and no `thread` field, so the customer still gets a reply. Any other `anthropic.APIStatusError` from the create call propagates to the caller.